Every step in Olga's release routine depends on the one before it, so she keeps telling Claude in her terminal not to move on until each connected tool has finished. Claude Code has an environment variable for this. In an interactive terminal session, `CLAUDE_CODE_MCP_AUTO_BACKGROUND_MS` set to `0` makes Claude wait for every MCP (Model Context Protocol) tool call until the call ends. That includes MCP tasks, the long calls that a server runs on its own side. She can put it in the `env` block of `settings.json`:

```json
{
  "env": {
    "CLAUDE_CODE_MCP_AUTO_BACKGROUND_MS": "0"
  }
}
```

While Claude waits, the tool call time limits, including the wall-clock limit and idle timeout, apply for the whole task. Pressing `Esc` or hitting one of those limits ends the call, and Claude Code asks the server to cancel the task.